A developer who reads a plant's defect records into another tool needs to know what appears when nobody has looked at a location yet. He expects an empty value and considers coding around it.

In Anthropic's Claude for Manufacturing plugin, the `ncr-writeup` skill never emits `null` there. The contract for the structured nonconformance report (NCR), `shared/contracts/ncr.md`, requires `qty` and `uom` (the part's unit), so every entry carries a number. An unchecked location is written as:

```
qty: 0
uom: <the part's unit>
checked: false
```

The `checked` field tells him whether that zero reflects an actual look. If "unknown" ever needs to be representable in the payload itself, the skill says that is a contract change raised with the contract's owner, not a null emitted quietly.